**Most of what I know about my clients is buried in long email chains in Outlook. Can Claude do anything useful with those?**

It can, through the Microsoft 365 connector that Anthropic announced on October 16, 2025. In Microsoft Outlook, Claude can access email threads, analyze communication patterns and extract insights from your correspondence. Anthropic names three things this helps you understand: project status, client feedback and team alignment. Your case falls under the second one, since you could ask Claude to go through the threads and draw out the feedback that clients have given.